**Q: I added an emoji to a folder name, and Claude Desktop never asked to keep it connected. Can a name really cause that?**

Yes. Claude Desktop on macOS 14 or later skips the prompt for a renamed or moved folder when either the old or the new location is very long, or contains symbols, emoji, or many spaces.

A few other path-related cases also rule it out: you connected the folder through a symbolic link, you moved it into a protected folder, or you moved it into a folder that your organization doesn't allow. In all of these, Claude can't reach the folder. To use it again, connect it to the session from its new location.